**`CMA_SANDBOX_CPUS` in the `.env` file**

`CMA_SANDBOX_CPUS` matters when the host of a self-hosted Claude Managed Agents Compose stack has fewer than two CPUs. The stack expects an x86-64 or Arm host with at least two. On anything smaller, set the variable to the host's CPU count at the time you create the `.env` file that Compose reads. For a single-CPU host, the line is:

```bash
CMA_SANDBOX_CPUS=1
```